**The `fits` test and binary search in `resized_size`**

Inside this Python function, which predicts the size the Claude API resizes an image to, `fits` accepts dimensions when each side rounded up to a multiple of 28 is at most `max_edge` and the token product is at most `max_tokens`. Portrait images are swapped, solved and swapped back. Otherwise a binary search finds the widest fitting width.

```python
import math

def resized_size(width, height, max_edge, max_tokens):
    def fits(w, h):
        return (math.ceil(w / 28) * 28 <= max_edge and math.ceil(h / 28) * 28 <= max_edge
                and math.ceil(w / 28) * math.ceil(h / 28) <= max_tokens)
    if fits(width, height):
        return width, height
    if height > width:
        h, w = resized_size(height, width, max_edge, max_tokens)
        return w, h
    aspect = width / height
    lo, hi = 1, width  # lo always fits; hi never fits
    while lo + 1 < hi:
        mid = (lo + hi) // 2
        if fits(mid, max(round(mid / aspect), 1)):
            lo = mid
        else:
            hi = mid
    return lo, max(round(lo / aspect), 1)
```